**Q: I lead a team and want to understand how adoption began. How did CircleCI first roll out Claude?**

CircleCI's work with Claude started broadly. The company encouraged teams across engineering, operations and go-to-market to experiment with it for prototyping, iteration and analysis. JP Leblanc, CircleCI's SVP Engineering, described the approach this way: "We encouraged teams to use AI to reimagine the art of what's possible." He credited the shared platform for the uptake, saying, "By providing a single, robust platform for AI exploration, we saw adoption numbers soar." CircleCI also selected Claude to power Chunk, its autonomous agent for CI/CD maintenance.